The MCP helpers of the Anthropic TypeScript SDK are four beta converters that turn Model Context Protocol (MCP) types into Claude API types and so reduce boilerplate. Each covers one kind of data:

- `mcpTools` handles tools.
- `mcpMessages` handles the messages of a prompt.
- `mcpResourceToContent` prepares a resource for use as message content.
- `mcpResourceToFile` prepares a resource for upload as a file.

One import brings in all four:

```typescript
import {
  mcpTools,
  mcpMessages,
  mcpResourceToContent,
  mcpResourceToFile
} from "@anthropic-ai/sdk/helpers/beta/mcp";
```